**Q: I've got a Python function, `fetch_entra_token`, that returns my Azure managed identity token as a string. How do I plug it into the Anthropic client?**

Pass the function itself to `WorkloadIdentityCredentials`, the Anthropic Python SDK's credentials class for Workload Identity Federation, along with your Anthropic IDs:

```python
import os
import anthropic
from anthropic import WorkloadIdentityCredentials

client = anthropic.Anthropic(
    credentials=WorkloadIdentityCredentials(
        identity_token_provider=fetch_entra_token,
        federation_rule_id=os.environ["ANTHROPIC_FEDERATION_RULE_ID"],
        organization_id=os.environ["ANTHROPIC_ORGANIZATION_ID"],
        service_account_id=os.environ["ANTHROPIC_SERVICE_ACCOUNT_ID"],
        workspace_id=os.environ.get("ANTHROPIC_WORKSPACE_ID"),
    ),
)

message = client.messages.create(
    model="claude-opus-5-6",
    max_tokens=1024,
    messages=[{"role": "user", "content": "Hello from Azure"}],
)
```

The SDK exchanges the Microsoft Entra token for an Anthropic access token and calls `fetch_entra_token` again for each refresh. Requests to the Claude API then go through `client.messages.create(...)` as usual.